A `CMA_RISK_DETECTION__SERVE` line in `.env` takes precedence over the settings file when self-hosted Claude Managed Agents runs on Docker Compose. The value it overrides is `serve` under `risk_detection`, which is set to `false` to turn off risk detection, the feature that reviews agents. Delete the line and follow the Docker Compose restart step. Resume any paused agents that you still want before turning the feature off, as the console can't resume them later.